A staff accountant preparing year-end figures needs gains split by how long tokens were held, along with sale proceeds and what remains in stock.

All of it sits in the nested `costBasis` object of TRES Finance's `assetBalance` results, which the tres-cost-basis skill in the TRES Finance plugin for Claude Code fetches per asset-wallet pair. The object is null if cost basis has not been calculated. Its fields are:

- `costBasis` / `totalCost`: total cost of current inventory.
- `totalRealizedGains`: net realized gains or losses.
- `totalShortTermRealizedGains` / `totalLongTermRealizedGains`: the split by holding period.
- `cogs`: cost of goods sold for disposals.
- `proceeds`: total proceeds from disposals.
- `totalRunningInventoryQuantity`: current inventory quantity.
- `runningBalance`: running token balance.

For her holding-period split she reads the short-term and long-term fields, for sales `proceeds` and `cogs`, and for remaining stock `totalRunningInventoryQuantity` and `totalCost`.